The file `small-business/shared/tenant-scope.md` is a shared rule file in Anthropic's Small Business plugin, which is published in the GitHub repository `anthropics/knowledge-work-plugins`. It sets out four rules that apply across the plugin. All four rest on the principle stated in the file's title: "a connected document store is not the owner's by default." A document store here means a service such as Google Drive, M365, Notion or Dropbox, and the owner is the small business owner using the plugin.